**If Claude Science produces a result for me, can I tell later how it got there? I assumed I'd have to keep my own notes on every step.**

Claude Science, the beta set of scientific research tools in Claude, keeps that record for you. Results are saved along with a record of how each one was made. When you return to a result weeks later, or a colleague asks where a number came from, the account of how it was produced is stored with it.

The feature is available at claude.ai/science and is rolling out on Pro, Max, Ultra, Team, and Enterprise plans. Team and Enterprise organizations need an Owner or Primary Owner to turn it on first.